An equity analyst covering software stocks has been asked how six listed rivals stack up against one another, both in how they operate and in how the market prices them. She wants the answer in a file her manager can open and sort through.

The comps-analysis skill addresses this task. It is part of the market-researcher agent plugin in Anthropic's GitHub repository anthropics/financial-services, and it teaches Claude to build institutional-grade comparable company analyses, known as "comps", which set a group of peer companies side by side. The analysis combines three layers: operating metrics, valuation multiples and statistical benchmarking. The output is a structured Excel or spreadsheet file meant to support informed investment decisions through peer comparison. The repository's README states that its agents draft work product for review by a qualified professional and do not make investment recommendations.